**Where does Claude Code put the token after `claude auth login`?**

*I logged in over SSH on our Mac build host and can't find anything in Keychain. Did the login fail?*

Check `~/.claude/.credentials.json` first. Claude Code normally stores the claude.ai OAuth token in the OS keychain on macOS, but when the Keychain can't be written, it saves the token in that file. That situation is typical in an SSH session, where the login Keychain stays locked. On Linux and Windows, `~/.claude/.credentials.json` is the regular location.

| Host | Token location |
|---|---|
| macOS | OS keychain |
| macOS, Keychain not writable | `~/.claude/.credentials.json` |
| Linux | `~/.claude/.credentials.json` |
| Windows | `~/.claude/.credentials.json` |